A contractor has a Microsoft account issued by a construction client but isn't a member of that client's Claude organization. When he uses Claude's Microsoft 365 connector with that account, Claude doesn't read a labeled project spreadsheet, and he wonders why the client's settings reach him.

The client has turned on sensitivity label blocking, a public beta for Claude Enterprise plans announced on November 18, 2026. An organization connects its Microsoft tenant and picks Microsoft Purview sensitivity labels, and Claude won't read the content of files and email carrying them, on a best-effort basis. In the connector, blocked labels apply to everyone who uses it with an account from that Microsoft tenant, including people outside the organization's Claude organization. The contractor's account comes from the client's tenant, so the client's blocked labels apply to him.